A grant writer named Priyanka has Claude reading her draft proposal, a Google Doc, straight from her Drive. Claude suggests tighter wording for three paragraphs, and she has been copying each revision into the document by hand. She would rather Claude change the document itself.

The Google Drive connector she is using lets Claude search Drive, read files, and make changes such as creating a file. Editing a Google Doc, Sheet, or Slides file is the job of separate connectors: Google Docs, Google Sheets, and Google Slides.

Since her proposal is a Doc, Priyanka goes to the Connectors directory at claude.ai/customize/connectors and connects the Google Docs connector. If she later wants Claude to edit the budget spreadsheet or the pitch presentation that go with the proposal, she connects Google Sheets or Google Slides from the same directory.